# Cold-Call Preparation in the Law Student Plugin

A cold-call is the moment in a law school class when the professor picks a student and questions them about the assigned reading. The Law Student plugin in Anthropic's GitHub repository anthropics/claude-for-legal includes a skill for this situation, cold-call-prep, which is invoked as `/law-student:cold-call-prep`. It predicts the questions the professor is likely to ask, drills the student on them Socratically, and flags the shaky spots so that the student knows what to re-read before class.

The skill's stated rationale is an imbalance of preparation. In its words, the professor "has read the case dozens of times and knows the questions; the student has read it once." Predicting and rehearsing the questions is meant to narrow that gap. The skill also limits its own claim, calling itself "Not a replacement for reading the case. A test that you actually did."

Prediction is possible, according to the skill, because professors cold-call in recurring patterns. It sorts those patterns into five categories: Facts, Holding/rule, Reasoning, Application/hypos and Policy/theory, where "hypos" means hypotheticals. Claude is told to choose 6-10 questions across the categories and rank them by how likely each is to be asked first. Facts usually lead, Holding follows, and the harder categories come afterward.

The whole workflow runs in four moves. Claude identifies the reading, predicts the questions with weight given to the professor's known tendencies, drills them, and writes a summary. Socratic drilling here means asking a question, waiting, pushing back, and narrowing the question when the student is stuck, all without giving answers. The post-drill summary sorts the questions into strong, shaky and missed, and it lists what to re-check before class.